**Q: For debugging Claude Tag config, is the Activity Feed all I need? I've been using it for everything.**

It answers only one of two questions. The Claude Tag Activity Feed events show which settings a change touched, so they are the tool for "what changed?".

For "what applies here, and why?", use the Claude Tag API to read what applies in the channel. That shows each setting and where it comes from. For example, if a Slack channel has a setting that you didn't expect, read what applies there to find the setting's origin, then check the Activity Feed events to see whether a change touched it. The Claude Tag API is in beta and is offered to Claude Enterprise organizations only.